Compaction is a server-side step, and its presence changes how a Claude API request's tokens should be counted. An engineer reviewing logs may be tempted to copy the top-level numbers from `usage` into a spreadsheet and stop there. For requests that ran compaction or another server-side step, that shortcut is a mistake, because the response lists the step's tokens separately. The place to look is `usage.iterations`, and the count for the request comes from adding those iterations together.